**What exactly goes in the next request after a `tool_use` response that holds a pending web search and my `run_command` call?**

Build the Messages API follow-up in three steps:

1. Keep the earlier messages and append the response's `content`, unchanged, as an `assistant` message.
2. Append a user message made only of `tool_result` blocks, one for each client `tool_use` block. The waiting server call gets none.
3. Send the same `tools` array so that web search is still defined.

```json
{
  "role": "user",
  "content": [
    {
      "type": "tool_result",
      "tool_use_id": "toolu_01PjgRJLbXrXEMZwDNYLnBqk",
      "content": "Linux demo-host 6.8.0-52-generic x86_64 GNU/Linux"
    }
  ]
}
```

Also return the container ID if the response includes a `container`, and resend `mcp_servers` if the waiting block is `mcp_tool_use`. Requests with Resumable Messages (beta) follow that feature's steps instead.